**Q: Coming from Sonnet 4.5 to Sonnet 5.6. OK to change system prompt and tools at switch time?**

Yes. When you migrate Messages API code to Claude Sonnet 5.6 from Claude Sonnet 5, Sonnet 4.6, Sonnet 4.5, Sonnet 4 or Haiku 4.5, you can change the system prompt and tools as part of the switch.

One case needs an extra step. Claude Sonnet 5.6 requests face a prefix check, which verifies that nothing before a returned thinking block has changed. If a conversation already holds blocks from a model with preserved thinking, also drop the failing blocks. To do so, send the `thinking-binding-controls-2026-08-01` beta header and set `prefix_mismatch_behavior` to `"drop_block"` in `thinking.block_binding` until that conversation ends.